**Storage layout of the law-student flashcards skill**

The flashcards skill in the law-student plugin of Anthropic's claude-for-legal repository keeps one markdown file per subject:

```
flashcards/
└── [subject]/
    └── cards.md
```

Each card is written in markdown, and its bucket (progress level) and review metadata sit inline on the card itself. The skill notes that this format is not optimal for very large decks, meaning over 500 cards, but is fine for typical law school deck sizes.